**Where in a `/brief incident` report do I find what happened when, what our team has done so far, and who's involved?**

Three sections of the incident brief in Anthropic's legal plugin answer those questions. "Timeline" is a chronological summary of events, based on the available sources. "Internal Response" reports what response activity has already occurred, drawing on email and chat. "Key Contacts" names the relevant people, both internal and external, identified from the sources.

All three depend on the connected sources that the `/brief` skill scanned. To see what was searched and what was not available, check the final section of the brief, "Sources Checked".